**Allow images and PDFs by URL: location, owner, delay and platforms**

**Allow images and PDFs by URL** is an organization setting found on the **Capabilities** page of the Claude Console, at platform.claude.com/settings/capabilities. Turning it off, which an organization admin can do, stops images and PDFs that use a `url` source. After a change, as much as an hour may pass before it applies. Three platforms have the setting and no others do: the Claude API, Claude Platform on AWS, and Claude Models on Google Cloud (Anthropic managed).